**The life of a deferred server tool call in the Claude Messages API**

Tools on Claude Platform differ in who runs them. The API runs a server tool, such as web search, and your code runs a client tool. Claude can call one of each in the same group of parallel tool calls, and the server call then passes through three stages.

In the first stage the call waits. The API holds back the server tool and returns `stop_reason: "tool_use"`, which gives your code the chance to run the client tools first. The held call is visible as a `server_tool_use` or `mcp_tool_use` block. No flag or status accompanies it, and the absence of a result block is its only sign.

The second stage starts when your results arrive. The API adds them to Claude's unfinished turn, runs the waiting server tool and carries on.

In the third stage the call has its result. For a server tool that Claude called directly, that result block opens the `content` of the next response. It points back to the call through its `tool_use_id` field: a `web_search_tool_result` block that answers the call `srvtoolu_01HxbWnMRmbWyMfUtJKC45rA` holds that same string in `tool_use_id`.

Call and result therefore live in different responses. On later requests, leave them that way, with three separate entries in `messages`:

1. the first response, which contains the waiting call
2. your user message of `tool_result` blocks
3. the next response

An agent loop does not have to track these stages. It needs no detection of waiting calls if, for every `tool_use` response, it returns the assistant content unchanged, follows it with a user message of `tool_result` blocks only, and repeats the same `tools`. Requests that enable Resumable Messages (beta) use that feature's steps for `tool_use` instead.